To show where each reported number came from, a Claude for Manufacturing skill emits a code-generated table ahead of any text that relies on it. Every figure gets its own row, under the columns Figure, Value, Computed from, and Filter or query. One sample row records PM plan documents found as "0 — not found by search," computed from the M365 library, with the note that "PM plan" was searched and the folder not enumerated. Anthropic's plugin file `computed-figures.md` makes the table mandatory whenever a run reports a number and calls it the figures block.